**Same AWS command shows up three times in our EFS platform setup for Bedrock. What are the arguments each time?**

`put-trusted-access-program-account-enrollment` sets the account's enrollment: `--program-identifier` names the program and `--opt-in` turns it on or off. An approved Enterprise Frontier Safeguards (EFS) platform on Amazon Bedrock first disables EFS (`anthropic-efs`) and Enterprise Data Controls (`anthropic-edc`), so the account won't inherit them if its AWS Organization enrolls, then enables the platform program:

```bash
aws bedrock put-trusted-access-program-account-enrollment \
  --program-identifier anthropic-efs \
  --opt-in disabled \
  --region us-east-1

aws bedrock put-trusted-access-program-account-enrollment \
  --program-identifier anthropic-edc \
  --opt-in disabled \
  --region us-east-1

aws bedrock put-trusted-access-program-account-enrollment \
  --program-identifier anthropic-efs-platform \
  --opt-in enabled \
  --region us-east-1
```

Be careful with the first two: disabling them could also end the account's zero data retention.